**A session budget bounds new work, so size it with a margin**

The session budget in Claude Managed Agents (beta) limits new work and is not an exact stopping point. Model spend past the cap is at most the cost of one model request for each thread. The tool calls in those final responses still run, and their web searches and running time also add to list cost, the session's total at public list rates. Choose the cap with that margin in mind.